A public OAuth client has no secret to present when its tokens are renewed, and Claude Managed Agents (beta) has a setting for that case. In a vault (Anthropic's managed credential store), an `mcp_oauth` credential for an MCP server can hold a `refresh` block, and inside it the public client writes:

```json
"token_endpoint_auth": { "type": "none" }
```

Confidential clients, which do hold a secret, set `type` to `"client_secret_basic"` or `"client_secret_post"` and add a `client_secret` field. Those three values are the full set that `token_endpoint_auth` accepts.